The computer toolset, a beta class in Anthropic's Python and TypeScript SDKs, lets Claude see desktop screenshots and use the mouse and keyboard through a driver you supply. Two partners publish drivers for it: Daytona and E2B. Browser Use and Browserbase are also partners, but the Browser Use driver and the Browserbase Stagehand driver target the browser toolset.